**Do expired CAs free their slot on a Claude Enterprise MCP tunnel?**

*I thought an expired certificate authority drops off by itself. Does it still matter when I add a replacement?*

It still counts. A Claude Enterprise MCP tunnel holds at most 2 certificate authorities (CAs), the certificates that sign your proxy's server certificate. The count includes every CA certificate that hasn't been revoked, expired or not. A tunnel with one expired CA and one valid CA is full. At the limit you will see one of two things: claude.ai shows "Limit of 2 certificates reached", or setup fails. Revoking is what takes a CA out of the count, so revoke the one that you no longer use before you add another.